**I run quality reviews on recorded calls after the fact, and I need to know when things were said and roughly who said them. My understanding is that Zoom's Scribe service is aimed at that sort of job. Correct?**

Correct. The `scribe` skill in the partner-built Zoom plugin, found in the `anthropics/knowledge-work-plugins` repository, names offline compliance or QA (quality assurance) workflows as one of its five scenarios for Zoom AI Services Scribe. It specifies the workflows that need three things: timestamps, channel separation, and speaker hints.

The scenario is explicitly an offline one. If a review needed a real-time live transcript or live media, the skill would send it to the plugin's `rtms` skill.